To look up the Zoom Probe SDK's API, the address is https://marketplacefront.zoom.us/sdk/probe/index.html, on a different host from the other documentation. Starting out with the SDK is covered at https://developers.zoom.us/docs/probe-sdk/get-started/, and the product docs sit at https://developers.zoom.us/docs/probe-sdk/. Changes are recorded in the changelog at https://developers.zoom.us/changelog/probe-sdk/. These links come from the Probe SDK reference map in the Zoom plugin for Claude, a partner-built plugin in anthropics/knowledge-work-plugins, which labels the first three as canonical documentation.